Files API outputs in self-hosted Claude Managed Agents are lost in a database restore if they were written after the backup. Download the ones that you need first, while the new release is still running. The new release is the one that you're rolling back from, or, in a restore that doesn't change releases, the release that you run.